**Planning note: adding workspace attachment to our Rust storage tool**

*Current state.* Our command-line tool uses the Anthropic Rust SDK to register buckets for customer-owned storage, part of Enterprise Frontier Safeguards (EFS, in beta). Registration is an External Storage request to the Claude Admin API, and an External Storage is Anthropic's record of a bucket. The next milestone attaches storage to workspaces and detaches it.

*Dependency.* The new crate that holds the workspace commands calls the Admin API, so it needs the SDK's Admin API methods turned on:

```bash
cargo add anthropic --features admin
```

*Beta value.* Our registration code never mentions a beta header, because the SDK sends `anthropic-beta: efs-2026-10-01` by itself on External Storage requests. Attach and detach are a different kind of call: they are workspace requests that set `inference_data_privacy`, and the SDK doesn't add the header to those. Both new commands must pass `efs-2026-10-01` to the SDK explicitly. Reviewers should look for it in each one.

*Long batches.* We manage many workspaces, and the `org:admin` access token that authenticates these requests is short-lived. When a request returns a 401 error, the tool should stop and ask the operator for a new token in `ANTHROPIC_AUTH_TOKEN`.

*First attach.* The first attach request that succeeds ties the bucket, its name, its key and its roles to our Anthropic organization, and that tie should be treated as permanent. The attach command will ask for confirmation before it sends the request.